`x-should-retry` decides the next step when a repeated Claude Plugins API upload also returns `registration_pending`, the error for stored files whose skills were not fully registered. With `true`, the server treats the failure as temporary: wait for `retry-after` and upload again, stopping at your own limit because each upload stores another version. With `false`, stop and contact support with the `request_id`. If an earlier version worked, setting `served_version_id` to it registers its skills again, but pins the plugin irreversibly.